An associate at a boutique law firm moves between a brewery's trademark question in the morning and a publisher's copyright dispute in the afternoon. She wants what she discussed for one client to stay out of the drafts for the other. The matter-workspace skill of the `ip-legal` plugin, in Anthropic's claude-for-legal repository, exists for multi-client practices like hers.

It creates, lists, switches and closes matter workspaces, and it isolates each client or matter so that context does not leak across them. She would create one workspace for the brewery and another for the publisher, switch between them as the day goes on, and close each when the matter ends. The command is:

```
/ip-legal:matter-workspace
```

Its options are new, list, switch, close and none, and it is intended for multi-client private practice only.